Go and Java developers who reach Claude through Google Cloud select the offering with an identifier from the Anthropic SDK. For Claude models that Google operates on Agent Platform, called Claude Models on Google Cloud (Google managed), a Java program uses `VertexBackend` and a Go program uses `vertex.WithGoogleAuth()`. For the Claude API that Anthropic operates, called Claude Models on Google Cloud (Anthropic managed), the Java name is `GoogleCloudBackend` and the Go name is `googlecloud.NewClient()`.